The `k12-lesson-plan-creation` skill from Anthropic sets citation rules for social studies sources. If Claude has web search, it is told to confirm a source before using it. A citation carries a full URL only when Claude verified in that session that it resolves, and call numbers and catalog IDs likewise appear only when verified. Otherwise the citation names the archive and collection and nothing more. Procurement details, search tips and alternate locations are left out, since they don't help a teacher mid-prep.